**What stays out of the sandbox by design**

Three parts of an agent deployment are deliberately kept apart from the sandbox where `bash` and file tools execute: vault secrets, session history, and the agent loop. This separation is built into Claude Managed Agents, which is in beta. Because the loop is hosted on Anthropic's servers, your control over it comes through configuration. You choose which tools the agent has, which permission policies apply, and what budget it gets, and those choices bound the agent loop.